**Our Claude Code gateway prints a boxed message about the public internet every time it starts. That's because we left `allow_cidrs` empty, isn't it?**

That's right. The message is shown while `access_control.allow_cidrs` is empty. Earlier versions displayed a start-up warning for this condition, and Claude Code 2.1.329 changed it to a notice that appears at every start of the gateway. In text logs the notice is drawn inside a box. Its message is that the gateway should never be exposed to the public internet.